**Q: Our MCP server uses Basic auth. How do I enter that when adding it to Claude as a custom connector?**

Put the scheme and the encoded credentials together in the `Authorization` header value. Under **Request headers** in the **Add custom connector** dialog, enter `Basic `, with the space, followed by the base64-encoded credentials. Claude sends that value as entered and adds no prefix, so the word `Basic` has to come from you. Some forms of the dialog show a **Send as** setting, which picks the header Claude sends your key in. For Basic authentication, choose **Authorization (no prefix)** there; the **Authorization: Bearer** option adds the `Bearer ` scheme instead. On an OAuth connection, `Authorization` can't be configured as a request header.